# Timeline of the Acme Q2 Expansion cleanup

"Clean up a stale deal" is a reference example for the crm-autopilot skill in Anthropic's Small Business plugin (GitHub repository anthropics/knowledge-work-plugins). It is an invented scenario in which a user has the skill audit a single HubSpot deal, and the skill presents findings and holds for approval. The events run in this order.

**Apr 18.** Sarah Lin, a contact on the deal "Acme Q2 Expansion," confirms pricing in the email thread "Re: Acme pricing."

**Apr 20.** A calendar meeting, "Acme — legal review walkthrough," includes `maria.chen@acme.com`, who is neither on the deal nor in HubSpot.

**The review.** The deal's `notes_last_updated` value is 22 days old, so it looks stale. The skill compares that date with recent emails and meetings, finds that the Apr 18 email and Apr 20 meeting are newer and were never logged, and proposes logging both as activities on the deal. It also proposes creating Maria Chen as a contact and associating her with the deal, within the same approval cycle as the field changes.

**The reply.** Item 4 proposes a later close date. The user answers: "Yes to all except 4 — leave close date alone, she might be optimistic."

**The writes.** The skill follows that selection exactly. The email is logged as an email activity, and the meeting as a call activity with attendees Sarah, Ben Rivera and the newly created Maria. The next step is updated, and `closedate` is not touched.

**The report.** It lists each change written, states "Close date unchanged per your call," notes that the deal stage was only flagged, and ends with a HubSpot reference to the deal.